**Double-clicking with the computer toolset**

A double-click of the left mouse button in the Claude Messages API lands in one of two places: at an (x, y) pixel position when `coordinate` is given, or wherever the cursor currently sits when it is left out. The input type describing this is `ComputerDoubleClickInput`. It arrives inside a tool use block identified by the two values below, and that block's type is `ComputerDoubleClickToolUseBlock`.

```
name: "double_click"
toolset_name: "computer"
```